Suppose a code exchange at `https://auth.claude.com/v1/oauth/token` fails with `invalid_grant` because the `code_verifier` doesn't match the authorization code. The code is now used up. The verifier belongs to a mechanism that Claude Platform OAuth, currently in beta, demands on all authorization requests: PKCE, from RFC 7636, and the method has to be `S256`.